`POST /v1/messages` is the request line of a raw HTTP Messages call to the Claude API. With Bearer authentication, three headers follow it:

```http
POST /v1/messages
Authorization: Bearer YOUR_API_KEY
anthropic-version: 2026-10-21
content-type: application/json
```

`YOUR_API_KEY` stands for a Developer API key created in the Claude Console. If that key is scoped to the organization, the request also has to name a workspace in an `anthropic-workspace-id` header.